**Waiting for a Message Batch and matching its results**

After a Message Batch has been created on the Claude API, the app polls until it is finished, for example once a minute, and then reads the output. Position can't be used for matching, since the first request's result might arrive fourth. A dictionary keyed by each request's chosen ID, `custom_id`, solves that. In the Python SDK, the polling call is `client.messages.batches.retrieve()` and the reading call is `client.messages.batches.results()`, both given `batch.id`:

```python
import time

# Check once a minute until the batch ends
while True:
    batch = client.messages.batches.retrieve(batch.id)
    if batch.processing_status == "ended":
        break
    time.sleep(60)

# Store each result under its custom_id
results = {}
for result in client.messages.batches.results(batch.id):
    results[result.custom_id] = result.result
```